`@claude approve` is a comment command that can count as your approval of a pull request's latest commit for the **Claude Approvals** check. Post it as a new comment with nothing else in it, from an account that has write access to the repository:

```
@claude approve
```

Adding a commit's full SHA after the command names that specific commit. On a pull request from a fork, the SHA is required.